Launch Radar, a Managed Agent template in anthropics/claude-for-legal, sends its memo to `./out/` by default. Posting to Slack, instead or additionally, can be arranged in two ways. The user can add a Slack MCP to the cookbook and update `memo-writer`, the worker that writes the memo, to post after writing. Alternatively, the orchestration layer can pick up `./out/launch-radar-<date>.md` and forward it, a pattern that keeps delivery out of the agent for easier testing.